**Mounted the wrong GitHub repo in my Managed Agents session. Can I detach it and point the session at the right one?**

No, you need to create a new session. In Claude Managed Agents, a beta feature that uses the `managed-agents-2026-04-01` header, GitHub repositories are attached for the lifetime of the session they were mounted in. Any change to which repositories are mounted, whether swapping one, dropping one or adding one, happens by creating another session with the corrected `resources` array.

On the existing session you can still list the repository resources and rotate their authorization tokens. GitHub repositories are also cached, so if the new session uses a repository that an earlier session already mounted, it starts faster.